**Q: I keep hearing about Claude Tag at work. What is it, and will it be able to read our issue tracker as soon as we finish setting it up?**

Claude Tag is Claude working inside your team's Slack channels. Setup does two things: it connects Claude to your Slack workspace, and it turns Claude Tag on.

Your issue tracker isn't part of that. Claude gets access to your other tools, such as an issue tracker or a data warehouse, after setup. The order is to pair the workspace, launch Claude Tag, give Claude access to your tools, and then verify that everything works. Running setup requires the Owner role in a Claude organization on a Team or Enterprise plan.